`BetaManagedAgentsSessionStatusTerminatedEvent` tells Go code that reads a Claude Managed Agents session stream to exit its event loop. The case for this type in the Anthropic Go SDK (beta namespace) inspects no fields and goes straight to a labeled `break`. Afterwards, `stream.Err()` is checked as it is for any other exit from the loop.

```go
events:
for stream.Next() {
    switch stream.Current().AsAny().(type) {
    case anthropic.BetaManagedAgentsSessionStatusTerminatedEvent:
        break events
    }
}
if err := stream.Err(); err != nil {
    panic(err)
}
```